A subtitle-translation service needs a small quality-check script that pulls finished work and scores it. The script should never start new translation jobs itself. So far it has borrowed the main service's identity, which can do everything in the workspace.

On Claude Models on Google Cloud (Anthropic managed), the matching Google Cloud IAM role is `roles/claude.viewer`, displayed as Claude Viewer. It holds every `get` and `list` permission on workspace resources, which are the read-only ones. It lacks `messages.create` and `messages.countTokens`, so the script can neither send messages nor count tokens, and trying either brings an HTTP 403 error.

Read-only reaches further than metadata. A Viewer can download file content through `files.get` and batch results through `messageBatches.get`. That suits this script, which needs the translated output. The developer gives the script its own identity and grants it the role on the Google Cloud project.